**Q: Is reranking required in the MongoDB hybrid search tool from the Claude Cookbook fraud agent, and how big is the candidate pool?**

It's optional and off by default. In that Claude Managed Agents example, the Python handler `tool_hybrid_search_similar_frauds` has `enable_rerank=False` and `fanout=5` as defaults, and the pool size comes from:

```python
def rerank_pool_size(k: int, fanout: int, *, enable_rerank: bool) -> int:
    return k * fanout if enable_rerank else k
```

With reranking on, asking for 5 precedents fetches 25 candidates from the `$rankFusion` search. If a `reranker` function is also supplied, the candidates are sorted by `relevance_score`, de-duplicated by `transaction_id` and cut to the top `k`. Without the flag, or without a reranker, the handler takes the first `k` candidates.